Claude Design is the Anthropic product that turns ideas into working interfaces. The user describes what they want, or starts from a sketch or screenshot, and Claude builds an interactive prototype. That prototype can be refined and then handed off to a team. Claude Design works inside any conversation with Claude and also has a dedicated space at claude.ai/design.